Storing skills in Notion, so that agents follow a user's preferences and ways of working, is a feature claimed in a Claude marketplace listing, and five of that listing's tools have skills in their names. Two refer to enabled skills: `notion-get-enabled-skills` and `notion-update-enabled-skills`. The other three are `notion-convert-page-to-skill`, `notion-upload-skill` and `notion-download-skill`. These tools come with the Notion connector.